**Q: Got sample code for keeping an MCP app's rows under the size cap?**

The payload-budgeting reference of the `build-mcp-app` skill (mcp-server-dev plugin) gives this TypeScript:

```ts
const MAX = 130_000;
let out = rows;
if (JSON.stringify(out).length > MAX) {
  const keep = referencedFields(spec); // field: + datum.X refs
  out = rows.map((r) => pick(r, keep));
  if (JSON.stringify(out).length > MAX) {
    const per = JSON.stringify(out[0] ?? {}).length || 1;
    out = out.slice(0, Math.floor(MAX / per));
  }
}
```

Full rows pass through unchanged unless their JSON is longer than `MAX`. Past that, `referencedFields(spec)` collects the columns the rendering spec uses, and `pick` keeps only those in each row. If the result is still too large, the code estimates per-row size from the first row's JSON length and slices to `Math.floor(MAX / per)` rows.